**Learning that a deployment run started, succeeded or failed**

The start and the outcome of a deployment run each have their own event type in the Claude API beta webhooks. A handler should not expect `deployment_id` in these events, since that field is not part of their data; the run is identified by `deployment_run_id` instead, which holds the ID of the triggering run. In `data.type`, a start appears as `deployment_run.started`, a success as `deployment_run.succeeded` and a failure as `deployment_run.failed`.